**When per-request Inference hooks events stop appearing**

An organization whose Inference hooks endpoint keeps failing can have request inspection suspended automatically, which protects live traffic after calls to the endpoint pass a failure threshold. From that point the Claude Compliance API records no per-request Inference hooks activities. Requests are either rejected, under a fail closed setting, or allowed through without inspection, under fail open. The event that marks the suspension in `GET /v1/compliance/activities` is `inference_hooks_circuit_breaker_tripped`.